A parking operator sends 3840x2160 px camera stills to Claude with a simple question: is the lot mostly full or mostly empty? After a move from Claude Haiku 4.5 to Claude Opus 5.6, input tokens per still jump from 1,560 to 4,784.

The resolution tier accounts for the jump. Claude 4.7 and later models, including Claude Opus 5.6, process images at high resolution automatically. They can spend up to roughly three times more visual tokens (28×28-pixel patches) than a standard-tier model such as Claude Haiku 4.5 spends on the same picture.

That extra fidelity serves computer use, screenshot understanding and dense documents. A coarse occupancy check does not call for it, so the developer downsamples each still before sending it, which controls token cost. Resizing ahead of upload also minimizes latency, and it simplifies any later work with coordinates, such as locating individual cars.